A bike-rental company restricts its AWS key to named workspaces. For a new route-suggestion feature, a developer tries to create a workspace and choose the key in a single step, which fails. He later adds the workspace to one place in the policy, and the attach fails once more.

Both failures follow from how Claude Platform on AWS handles a customer-managed encryption key (CMEK) whose key policy lists workspaces. A workspace that doesn't exist yet can't appear in such a policy, and an existing one must appear in each list the policy contains. The working order is:

1. Create the workspace without selecting the key.
2. Add the workspace to every workspace list in the key policy.
3. Attach the key and click **Save**.